**`media_download_failed_error` (Claude Managed Agents, beta)**

`media_download_failed_error` is an error type on `session.error` events in the Claude API's beta Managed Agents sessions. It means that the URL of an image or document could not be downloaded and that the agent went on without it. Since the session keeps running without that content block, the error's `retry_status` is always the following:

```json
"retry_status": { "type": "retrying" }
```